**Moving a SPIRE workload from a pod to a host**

In a Kubernetes pod, a sidecar container and a shared volume deliver the JWT-SVID, the signed SPIFFE token a workload uses for Workload Identity Federation with the Claude API. A VM or bare-metal machine has equivalents for both pieces. A shared directory replaces the volume, with the workload and the token fetcher each pointed at it. A system service running next to the workload replaces the sidecar container. The program that runs as that service is the same one used in the pod, spiffe-helper.